**Q: `oauth_app_id` is missing on a bunch of my federated authentication records. Bug?**

That is expected behavior. On a `platform_federated_authentication` activity from the Claude Compliance API (`GET /v1/compliance/activities`), `event_data.oauth_app_id` names the OAuth app the caller requested to authenticate as, with a value like "clid_01HXZ4...". The field is absent when the caller was not authenticating as an OAuth app.

This activity type also covers federated workload identities that exchange an OIDC token for Anthropic API credentials, and a caller that is not acting as an OAuth app has no app ID to record. Treat the field as optional in your parser, and remember that the enclosing `event_data` object can also be missing or null.